A game studio's playtesting agent clicks through a level editor and files bug reports through a tool the team defined. To get fine-grained streaming for that tool, the code has always sent the `fine-grained-tool-streaming-2025-05-14` beta header. While porting the agent to Claude Haiku 5.5, the developer plans to leave that header alone.

Leaving it would break the agent. Claude Haiku 5.5 handles computer use through the `computer_toolset_20260801` toolset, and a Messages API request that sends the `fine-grained-tool-streaming-2025-05-14` header together with a toolset entry returns a 400 error.

The replacement is a per-tool setting. Remove the header, and add this to each user-defined tool (a tool the developer defines) that needs fine-grained streaming:

```json
"eager_input_streaming": true
```

For the studio, that means the bug-report tool gets the setting. The older `computer-use-2025-01-24` beta header goes away in the same migration.